The `ApiKey` property of `AnthropicClient`, in the Anthropic C# SDK, gives the client an explicit Claude API key. It is meant only for cases where one specific key has to be injected, and the value should never be a literal written into the code. The example reads the key from an environment variable and throws when that variable is missing.

```csharp
using Anthropic;

AnthropicClient client = new() {
    ApiKey = Environment.GetEnvironmentVariable("MY_API_KEY") ?? throw new Exception("MY_API_KEY is not set")
};
```